**Handling uncited text blocks in a Claude API response**

A response to a request with citations enabled can mix cited and uncited text blocks. In the Claude Cookbook's PetWorld support example, the opening line "Based on the documentation, I can explain why you don't see tracking yet: " has no citations, while the next block has two. Python code that reads citations from every block must therefore test for them first and pass the uncited blocks through unchanged. The cookbook's test confirms both that the attribute exists and that it holds something:

```python
for content in response.content:
    if content.type == "text":
        if hasattr(content, "citations") and content.citations:
            for citation in content.citations:
                print(citation.cited_text)
```